**Q: Where does Claude get my MCP server's name from? The filename? package.json?**

It comes from the `McpServer` object. In the MCP TypeScript SDK, which also works from plain JavaScript, `McpServer` is the object that speaks MCP, and the `name` and `version` that you pass to it are what a client such as Claude sees when it connects:

```js
import { McpServer } from '@modelcontextprotocol/sdk/server/mcp.js';

const server = new McpServer({ name: 'quickstart-server', version: '1.0.0' });
```

Claude's MCP server quickstart shows the difference. The file is `server.mjs` and the project folder is `mcp-quickstart`, yet the name Claude sees is `quickstart-server`, at version `1.0.0`. To present a different name to clients, change the `name` value in that constructor call.